A developer at a recipe-planning startup has been copying prompts into a chat window and pasting the answers into the app's database by hand. She wants her backend to do this itself, and later she hopes to hand longer jobs to an agent without running her own servers for it.

The Claude API covers both goals. It is a RESTful API, served at `https://api.anthropic.com`, through which her own code can use Claude models and Claude Managed Agents, Anthropic's managed agent infrastructure. For the meal plans, her backend sends messages to Claude with `POST /v1/messages`. For the longer jobs, it can run agent sessions in managed cloud sandboxes, starting with `POST /v1/sessions`, which belongs to the Sessions API and is in beta. Both paths sit under the same base address.